**The local Microsoft 365 connector in Claude Desktop on 3P**

The local Microsoft 365 connector is a Microsoft 365 server that Claude Desktop on 3P runs as a local process on every user's device. Sign-in to Microsoft Entra happens on that device, and the server calls Microsoft Graph directly from there. Anthropic's infrastructure carries none of the Microsoft 365 data and none of the tokens. The data can still leave the device in another way: any content that Claude reads through the connector becomes part of the conversation, and the conversation goes to the organization's inference provider.